**Standard tool use and programmatic tool calling differ in the destination of results**

Programmatic tool calling and standard tool use in the Claude API part ways at the moment a tool returns. Standard tool use places every result in Claude's context, where Claude reasons over it before making the next call. Programmatic tool calling has Claude write a script that runs in the code execution container, and each result goes back to that running script, not to Claude's context. Only the script's final output returns to Claude.